**Q: How do I point @Claude at different GitHub repos in just one Slack channel? And will the org's default repos still be there too?**

Set the repos on that channel's agent scope, the configuration overlay that applies to exactly one channel. The parent's repos will not carry over. The `config-guide` skill of the claude-tag-troubleshoot plugin says default GitHub repos are resolved first-non-empty: an agent scope that sets any repos replaces the parent's list entirely. Adding even one repo to the channel agent scope fully overrides the list from the workspace agent scope or the org-level agent, so include every repo the channel should have by default. If the channel should simply inherit the parent's list, leave the field empty.